The list of features that turn off or change under customer-managed encryption keys (CMEK) on Claude Enterprise is meant to be reviewed with the team before CMEK is set up. It includes entries such as Code Review and Claude in Slack, and it is not exhaustive. Beta and research preview features carry an additional warning: the organization's key might not cover them, and they can break in CMEK organizations.